A catalog job that asks Claude for one description per product has to attach each answer to the right product afterward. Order cannot do that, because the Message Batches API makes no promise about the sequence of results. The Go SDK provides a label for the purpose: set it on every request at submission, then read it back from each result.

```go
req := anthropic.MessageBatchNewParamsRequest{
    CustomID: "product-42",
    Params:   params, // an anthropic.MessageBatchNewParamsRequestParams
}
```

The label is the `CustomID` field, and `result.CustomID` on the returned result will be `"product-42"` wherever in the output it appears.